Context editing and compaction are configured in C# with beta-endpoint types of the Claude API. A context editing request, for example, sets the two properties below on the beta `MessageCreateParams`. Anthropic's official C# SDK groups these configs with `BetaMessage`, `BetaTool*`, `Speed` and `BetaRequestMcpServerUrlDefinition`, all under `Anthropic.Models.Beta.Messages`. Constants shared across beta features are found in the separate namespace `Anthropic.Models.Beta`.

```csharp
ContextManagement = new BetaContextManagementConfig
{
    Edits = [new BetaClearToolUses20250919Edit { Keep = new BetaToolUsesKeep(3) }]
},
Betas = ["context-management-2025-06-27"]
```